An agricultural cooperative is designing a mobile card for its finance lead: each card shows an agronomist who wants more Claude usage, along with that person's present cap and how much of it has been spent this month. The developer plans to fetch those figures separately for every card.

That extra fetch is normally unnecessary. In the Spend Limits API, available to Claude Enterprise organizations only, a `pending` spend limit increase request includes a live `spend_summary` holding the requester's current effective spend limit and period-to-date spend. One call to `GET /v1/organizations/spend_limit_increase_requests` with `status[]=pending`, using an Enterprise Admin API key with `read:spend_limits`, can fill the cards.

The card layout still needs an empty state. `spend_summary` might be `null` on a pending request when it could not be computed, and it is `null` on `approved` and `denied` requests.